Only fast mode usage, broken out per model for a week in February 2026, comes back from this cURL request by a Claude Console organization:

```bash
curl "https://api.anthropic.com/v1/organizations/usage_report/messages?\
starting_at=2026-02-01T00:00:00Z&\
ending_at=2026-02-08T00:00:00Z&\
speeds[]=fast&\
group_by[]=model&\
bucket_width=1d" \
  -H "anthropic-version: 2026-10-21" \
  -H "x-api-key: $ANTHROPIC_ADMIN_KEY"
```

The other valid filter value is `standard`. To put both next to each other, swap the filter for `group_by[]=speed`. The dimension behind both options is `speed`, on the legacy Usage and Cost API's usage endpoint.